The Admin API is available only in part on Claude Platform on AWS. Four groups of its routes are offered:

- Workspace routes, under `/v1/organizations/workspaces`
- External key routes, under `/v1/organizations/external_keys`
- Telemetry destination routes, under `/v1/organizations/telemetry_destinations`
- Usage and Cost Analytics API routes, under `/v1/organizations/analytics`

No other Admin API route can be used on this platform.